`created_by` names the user who created a project in each row returned by Get Chat Project Usage, the beta Claude API endpoint for Claude Enterprise organizations (API key scope `read:analytics`). It is a user object with a tagged `id` such as `user_...`, an `email_address`, and a `type` that is always `"user"`. With placeholder values it looks like this:

```json
"created_by": {
  "id": "id",
  "email_address": "email_address",
  "type": "user"
}
```

The field is null if the project was deleted before attribution was recorded, or if the creator's account no longer exists.